Say the outage on your AI security server is fixed, but the Inference hooks circuit breaker in your Claude Enterprise organization is still tripped and enforcement is off. Anthropic's automatic checks can reset the breaker, though they end if an Owner makes configuration changes. The manual route is open at any moment and belongs to an Owner, who restores enforcement by switching on **Enforce verdicts** again.